**Went through task design, harness, metrics, grader and noise floor on our Claude agent's eval. Everything held up. Should I add a couple of soft concerns so the report doesn't look empty?**

Leave them out. An eval audit has no quota of concerns, and when the eval passes the checks, "nothing is wrong" is a valid result that you should state plainly. Don't manufacture issues to fill the page.

If you want to offer something beyond the clean result, two practices are worth suggesting whatever an audit finds: maintaining the eval as a living suite that keeps being updated, and periodically asking a strong model where a reasonable person would disagree with a label.